**Hidden keywords in a stock photo library**

Photographers embed titles and keywords inside the files they submit to Ravi's stock library. He asks Claude Opus 5.6 (`claude-opus-5-6`) to expand those keywords, but it never mentions them. He also wants to clear out rejected submissions afterward.

Claude does not parse or receive any metadata from images passed to it. Ravi's own code must extract the keywords and send them as text beside the picture, as in this Python content block:

```python
{"type": "text", "text": "Existing keywords: harbor, dusk. Suggest five more."}
```

For cleanup, the upload route matters. Uploaded images cannot be deleted, except those uploaded with the Files API, which can be deleted there. Ravi uploads each photo once, references it by `file_id`, and deletes rejects through the Files API. That source type is unavailable on Amazon Bedrock and Claude Models on Google Cloud (Google managed), which take only base64. Anthropic does not use uploaded images to train models.